The member scopes of Admin API user management split viewing from acting. On an Enterprise Admin API key, `read:members` lists and looks up members and invites, and reads roles along with their permissions. `write:members` creates and withdraws invites, changes member roles, and removes members; signing members out everywhere is also included but is in beta. Because the write scope does not cover read endpoints, a key doing both kinds of work holds both scopes.